Turning ten open tabs into a brief by hand involves copying text from each page and pasting it somewhere else. Claude can skip that step: it opens the tabs, pulls the content from each, and writes the brief from what it collected, with no copy-paste. Research of this kind, which starts on the web and finishes as a deliverable, is one of the uses of Claude in Chrome, where Claude reads and navigates websites in the Chrome browser.